**My Claude API request has instructions, a style guide and a glossary, and none of them change. Three cache markers, or fewer?**

A single one can do the job. Put one `cache_control` breakpoint on the final static block, the glossary in your case. Claude prompt caching performs automatic prefix checking: from your breakpoint, it finds the longest prefix that a previous request already wrote to the cache.

```json
"system": [
  { "type": "text", "text": "<instructions>" },
  { "type": "text", "text": "<style guide>" },
  {
    "type": "text",
    "text": "<glossary>",
    "cache_control": { "type": "ephemeral" }
  }
]
```

The condition is "already wrote": the check matches only entries that earlier requests created, and it examines at most 20 positions per breakpoint. Extra breakpoints become useful when sections change at different rates.